**Q: What permissions does my AWS login need to connect storage for Enterprise Frontier Safeguards on Claude Platform on AWS? Must I write a policy by hand?**

The IAM principal you sign in with has to be permitted to set up storage. You don't need to write anything for that if the principal has the `AnthropicFullAccess` policy, since it already includes this permission.

If you prefer a policy of your own, allow the required `aws-external-anthropic` actions on `Resource: "*"`. Examples include `RegisterAccountExternalStorage`, which connects a storage destination, and `ActivateAccountExternalStorage`, which runs **Test setup**. Workspaces can use your bucket for Enterprise Frontier Safeguards (EFS, in beta) once **Test setup** passes.